Tomasz offers three Claude models to staff through Claude Desktop on third-party inference (3P) with Amazon Bedrock. He wants proof, not a guess, that hands-off sessions will keep working once February 2027 passes.

What he needs to verify is the provider's review for Auto mode, where a safety check blocks actions it judges risky. Claude Code's built-in check, which fills in when the provider doesn't review, ends on February 16, 2027, so the test belongs before that date. Tomasz follows the procedure "Test Auto mode checks on one device," beginning at the step **Start a Code session in Auto mode**, and repeats it for every model that users can select, three runs in his case. He then reads the diagnostic report. A model passes if the report contains a `verdict` line and has no `no_verdict` line.